**Why a key press doesn't reach a Claude Code mod's button**

If the user presses a key and the callback of a button or field drawn by a Claude Code mod never runs, check where keyboard focus is. Mods are plugins that draw in places like a pane or the band above the prompt, and their controls respond to keys only when that pane or band is focused. A digit hotkey on the band and an `action` binding are the exceptions, since neither depends on the pane or band having keyboard focus.